**Q: A little orange dot appeared on one of my Claude tabs in VS Code. Does that mean an error?**

Orange isn't an error signal. In the Claude Code VS Code extension, the dot on a conversation tab's icon tells you when it's time to go back to that conversation, which helps when you have several running in parallel. There are two colors:

* **Orange**: Claude finished its work while the tab was hidden.
* **Blue**: Claude is waiting for your permission.

Your orange tab therefore has a completed response ready to read, while a blue one needs you to answer a permission request.